# How to connect a Kotlin MCP server to Claude for Desktop

These steps attach the Kotlin weather server, built with the Model Context Protocol (MCP) Kotlin SDK on JDK 17 or higher, to Claude for Desktop as its host. The server uses MCP protocol version 2025-11-25, so clients that support only 2026-07-28 cannot connect to it.

1. **Add the entry point.** `runMcpServer()` is the function that creates the server and its STDIO transport.

   ```kotlin
   fun main() = runMcpServer()
   ```

2. **Build the shadow JAR.** `./gradlew run` starts the server directly while you develop. For production use, build the JAR and launch it with Java:

   ```bash
   ./gradlew build
   java -jar build/libs/weather-all.jar
   ```

3. **Get a current Claude for Desktop.** Install it from https://claude.ai/download, or update an existing installation to the latest version.

4. **Open `claude_desktop_config.json`** in a text editor, and create it if it is not there yet.
   - macOS: `~/Library/Application Support/Claude/claude_desktop_config.json`
   - Linux: `~/.config/Claude/claude_desktop_config.json`
   - Windows: `$env:AppData\Claude\claude_desktop_config.json`

5. **Describe the server.** On macOS or Linux, give the absolute path of the JAR:

   ```json
   {
     "mcpServers": {
       "weather": {
         "command": "java",
         "args": [
           "-jar",
           "/ABSOLUTE/PATH/TO/PARENT/FOLDER/weather/build/libs/weather-all.jar"
         ]
       }
     }
   }
   ```

   On Windows the second argument has escaped backslashes: `"C:\\PATH\\TO\\PARENT\\FOLDER\\weather\\build\\libs\\weather-all.jar"`.

6. **Save the file and restart Claude for Desktop.** Then try a question such as "What's the weather in Sacramento?", which should lead to a call to one of the `weather` server's tools. Only US locations work with this server.